**Comparison: misleading figures and their treatment in growth-pulse**

Some numbers in connected tools cannot go into a growth report as they appear. The growth-pulse skill in Anthropic's Small Business plugin names several cases and tells Claude how to handle each.

| Case | Mistake to avoid | Required treatment |
|---|---|---|
| A campaign whose revenue can't be traced | Assigning revenue on a guess | Say that the attribution is unavailable |
| CRM forecast value | Reporting it as revenue | Label which figures are deal values and which are invoices |
| Sales-by-customer summary | Keeping both rows for one customer | Filter rows marked as totals first |
| QuickBooks P&L summary | Reading expenses or margin from it | Total the rows |

The first two cases are settled by wording. Attribution means tracing revenue to the campaign that produced it, and the skill forbids inventing that link because, it says, fake attribution has moved real budgets. For CRM figures, its principle is that deal values are hopes while invoices are facts.

The last two cases are settled by processing rows. The sales-by-customer summary returns two rows for the same customer: a parent summary row and a separate total row. Unless the totals are filtered out before customers are ranked or concentration is computed, that customer lands in the list twice and concentration is overstated. The skill calls this double-counting inside one source. For QuickBooks expenses and margin, it directs Claude to add up the rows in place of the summary figure, and it cites Trap 2 in the shared file `../../shared/quickbooks-report-traps.md`.